The Market Researcher plugin's competitive-analysis skill, published in Anthropic's GitHub repository anthropics/financial-services, includes a Frameworks Reference with a line for the Financial Services industry. That line offers two common axis pairs for a 2x2 matrix, a chart that two dimensions divide into four quadrants. Product complexity × customer sophistication is listed first, and scale × specialization is listed second.